**Can two teams be told apart by their watermark?**

*Idea: my company and a partner both generate text through the Claude API. Could we read the watermark to sort out whose organization produced which paragraph?*

That won't work, because the watermark holds no such data. Anthropic's text watermark appears on text generated by supported Claude models, and it carries no information about the developer who sent the request or about that developer's organization. It isn't a per-customer ID, so nothing in it identifies your company or your partner as the requester.

For background on the mechanism, read Anthropic's post [How Claude's text watermark works](https://www.anthropic.com/news/claude-text-watermark).